**What kinds of events can I report back to Claude after a browser action? Is there one for closing a tab?**

The Claude Messages API defines four entry types for the `state_changes` array on a `browser_state` block, and none of them is a tab-closed event:

- `tab_opened` marks a tab that the call opened and left open.
- `download_started` marks a file download that began during the call.
- `download_completed` marks a download that finished during the call.
- `download_failed` marks a download that failed or was cancelled during the call.

The `browser_state` block sits in the `tool_result` that answers a browser toolset call. Its separate `tabs` array is the full inventory of tabs open after the call, so a closed tab is simply absent from that list.